# Troubleshooting: MCP server state survives with one client and vanishes with another

**Symptom.** A Model Context Protocol (MCP) server written for session-based MCP holds a resource between tool calls. With one client the resource is still there on the next call, and with a different client it is gone.

**What is typically affected.** The missing item is application state that the server scoped implicitly to the session. A shopping cart built up over `add_item()`, `add_item()`, `checkout()` is the standard case. A Playwright browser instance, a database transaction and an open file descriptor belong to the same category.

**Cause.** SEP-2567, the MCP proposal created on 2026-03-11 and now Final, described the underlying problem. Clients never agreed on what a session meant, even after the concept had spent over a year in the spec. Session scope could be a single tool call, an application launch or a page load, depending on the client, and resumption was almost never implemented. The server author had no way to foresee which behavior an arbitrary client would bring.

**Why the proposal did not keep sessions.** SEP-2567 judged that the session abstraction imposed three constraints with no matching benefit: fixed cardinality, undefined lifetime, and list endpoints that could not be cached across session boundaries. It held that explicit identifiers can serve application state.

**Resolution.** SEP-2567 removes protocol-level sessions and the `Mcp-Session-Id` header altogether. Redesign the server so that it mints an explicit state handle, meaning an identifier for the piece of state, and returns it to the model. The model then supplies that handle in later calls. Because SEP-2567 is a historical record of the accepted design, confirm details against the current MCP specification and its changelog.